A data scientist at an airline proposes scoring each release of the booking assistant by having another model pretend to be a traveler, with a judge rating the whole chat. His manager asks whether those scores can decide what ships.

Anthropic's "A guide to the anatomy of effective commerce agents" (September 2, 2026) calls these simulated-user evals a poor tool for measurement. Two non-deterministic systems interacting need larger samples, cost more per trial, are harder to judge, and produce failures that are hard to attribute.

The guide still gives them a role. They are useful for finding coverage gaps and for a general vibe check on the agent. Its advice is to use them to discover cases, then write each case as a snapshot: a constructed test state plus one test user message, graded on the outcome.